**How do I tell which MCP server didn't connect in my Agent SDK app?**

In the Claude Agent SDK, each query begins with a `system` message of subtype `init` that reports the connection status of every MCP (Model Context Protocol) server. Loop over that list and look for `"failed"`. Put the check inside the loop that reads your `query()` messages.

TypeScript reads the list from `message.mcp_servers`:

```typescript
if (message.type === "system" && message.subtype === "init") {
  for (const server of message.mcp_servers) {
    if (server.status === "failed") {
      console.error(`Server ${server.name} failed to connect`);
    }
  }
}
```

Python reads it from `message.data` on a `SystemMessage`, imported from `claude_agent_sdk`:

```python
if isinstance(message, SystemMessage) and message.subtype == "init":
    for server in message.data.get("mcp_servers", []):
        if server.get("status") == "failed":
            print(f"Server {server['name']} failed to connect")
```